Lower cost is only one gain from keeping a cached prefix alive between bursts of Claude API traffic. Effective throughput can also rise, because a request that hits the cache uses up less of its input-token rate limit than one that misses. The underlying rule is that prompt cache reads are not counted toward input-token rate limits on most models. Haiku 3.5 is the documented exception to that rule.